**Is the host allowlist in Claude Managed Agents part of the agent, the session, or something else?**

Put it on the environment. When you create one with `POST /v1/environments` (beta `managed-agents-2026-04-01`), the hosts permitted under limited networking go in an array at `config.networking.allowed_hosts`:

```json
{
  "name": "restricted-env",
  "config": {
    "type": "cloud",
    "networking": {
      "type": "limited",
      "allow_package_managers": true,
      "allow_mcp_servers": true,
      "allowed_hosts": ["api.example.com"]
    }
  }
}
```

The array sits beside `"type": "limited"` and the two `allow_` booleans, so a single `networking` object can permit package managers, MCP servers and named hosts together. In this body the host is written as a plain name, `api.example.com`. A session then selects an environment through its `environment_id` field.